**Which Ruby approach fits when Claude needs to call a function**

Letting Claude call an external function from a Ruby program is done through tools, and the Anthropic Ruby SDK offers a choice of three ways to work with them. If you want to run each call yourself, use manual tool handling. If you need to see the tool's input while it is still arriving, use streaming tools. When the SDK should run the tools and keep the conversation going without your own loop, pick the auto-looping tool runner, bearing in mind its beta status.